**Q: I came across something called Replay Theater for Claude Code. What is it?**

Replay Theater is a Claude Code mod, meaning a plugin with a hooks module that can change what Claude Code does and draw its own UI. It lives in the anthropics/claude-code-playground GitHub repository, in the folder `claude-code/mods/replay-theater`. With it, you can step through the file edits Claude made in the last turn, one diff at a time.

The mod is shared as an example of one pattern: it records tool calls without changing them, then offers a pane with buttons so you can review them afterwards. It is shared as-is and is not an official Anthropic product, and no support or maintenance is implied.